`write:members` is the scope that an Enterprise Admin API key must carry to create a Claude Enterprise invite with `POST /v1/organizations/invites`. It is enough by itself only for a `user` invite with no groups. In two cases the key needs `write:rbac_groups` as well: when `role` is `managed`, and when the `rbac_group_ids` list of groups to assign has at least one entry.